**Q: My script crashed on a Claude Security ownership transfer event because the old owner was missing. Every transfer must have a previous owner, so is this a bug?**

No, that assumption is wrong. On a `claude_security_scan_project_ownership_transferred` activity in the Claude Compliance API feed (GET `/v1/compliance/activities`), `previous_owner_id` is optional and nullable. When it is set, it identifies the person who owned the scan project before the transfer, with an ID like "user_...". When the project had no owner beforehand, the field is absent.

The person who received the project is given by `new_owner_id`, which is required. Update the script so that it relies on `new_owner_id` and handles a record without `previous_owner_id`.